An architecture firm runs its email and documents on Microsoft's suite and tracks clients in Salesforce. The office administrator installs Anthropic's Small Business plugin and cannot find either product among the plugin's registered connectors.

That is expected. The plugin's connector map says that Microsoft 365 and Salesforce are added by the owner as custom connectors and are not in the plugin's manifest. Once added, they satisfy the map's category gates, the requirements that open a skill's connected path. "Mail" means either Gmail or Microsoft 365, and "a file store" means either Google Drive or Microsoft 365. Microsoft 365 is one connector that covers both categories, so a single addition serves as the firm's mail and its file store. Salesforce counts as "a CRM," alongside HubSpot, Monday.com and Zoho CRM.